**I have a spreadsheet full of IDs and I keep mixing them up. What do a user ID and an RBAC group ID look like when adding a group member via the Claude API?**

The prefixes in Anthropic's example for the Add RBAC Group Member endpoint give you a way to tell them apart. The sample User ID is `user_01WxYzAbCdEfGhJkMnPqRsTu`, which begins with `user_`. The sample RBAC Group ID is `rbac_group_012rppKaSVsmTo6NqRDXQXNF`, which begins with `rbac_group_`. The group ID fills the `rbac_group_id` slot in `POST /v1/organizations/rbac_groups/{rbac_group_id}/members`, and the User ID goes in the request body as `user_id`. This endpoint is available to Claude Enterprise organizations only.